**Does it even matter which Claude model I name in a request? I figured they were interchangeable and billed alike, so I left the quickstart's value alone.**

It matters. Claude models differ in both capability and cost, so the model you name affects what it can do for you and what you pay. The Models overview on Claude Platform compares the models on those two points:

https://platform.claude.com/docs/en/models/overview

You choose the model in each Messages API request. This PHP SDK call uses the quickstart's choice, `Model::CLAUDE_OPUS_5_6`:

```php
$message = $client->messages->create(
    model: Model::CLAUDE_OPUS_5_6,
    maxTokens: 1000,
    messages: [
        ['role' => 'user', 'content' => 'Suggest a name for a bakery.'],
    ],
);
```

Once you're comfortable with the basics, check the comparison and decide which model suits your application.